**The session's `usage` object**

`usage` on a Claude Managed Agents (beta) session object holds tracked spend, alongside the session's `budget`. `usage.list_cost` is the consumed list cost, meaning everything the session used priced at public list rates. `usage.active_seconds` is the running time on which runtime cost is priced, and it counts overlapping activity from concurrent threads once. On a session paused with the stop reason `budget_reached`, `usage.list_cost` reads at or a fraction past the cap, `max_list_cost`, because the request that crossed the cap completed before the pause.